**The two approaches of `/pdf-viewer:fill-form`**

`/pdf-viewer:fill-form`, the form-filling command in Anthropic's PDF Viewer plugin, describes two ways of working. The user-driven approach is meant for simple, well-labeled forms, and the user enters the values when prompted. The AI-assisted approach is meant for complex forms, for forms with unnamed fields, and for cases where Claude already has context for the values. In that second mode Claude inspects the fields and fills them itself.